A product designer at a travel-booking site notices complaints about the seat-selection step. He has two questions: how many people does this affect, and what is going wrong on their screens? A count alone won't tell him what to redesign, and watching one visit won't tell him whether it matters.

Fullstory MCP, the Fullstory connector for Claude, is described in its marketplace listing as giving Claude "both halves of product investigation." The first half is analytics, used to size a problem. The second is session replay, the recorded view of a user's visit, used to see why it happened. With the connector added, the designer can ask Claude to measure how widespread the seat-selection trouble is and then open replays to find the cause, in the same conversation.